`cache_control` placement in a Claude API computer use loop follows a one-plus-three pattern that keeps prompt caching effective. One breakpoint goes after the system prompt and tool definitions. Up to three more go on the most recent turns, one on each turn's last `tool_result` block, and they move forward every turn. A batch action, meaning several computer use calls in one turn, needs care: several breakpoints inside it act as one, yet each counts toward the limit of four.